After tightening the output limit on a meeting-notes summarizer to control costs, a developer started getting summaries that stopped mid-sentence. He had sized the limit for the summary alone, forgetting that Claude reasons first.

On the Claude API, `max_tokens` is a hard limit on thinking (Claude's reasoning) and text together. Tokens spent thinking use up the same allowance as the answer, and a limit that's too low cuts the answer off. He should set `max_tokens` with room for both, checking `usage.output_tokens_details.thinking_tokens` on typical requests to see how much thinking they take.

The limit applies per request. When the summarizer calls tools to fetch calendar details, each request of that tool loop has its own `max_tokens`, so the value doesn't bound the whole loop. To reduce the thinking itself, a lower effort level makes Claude think less often and for less time.